While adapting a multi-model writing example for her bakery chain's menus, Lucia added a `{season}` placeholder to a prompt. The next run stopped with the message `Missing required prompt variable: 'season'`.

The message comes from the `FlexibleOrchestrator` class in the Claude Cookbook recipe on the orchestrator-workers pattern (December 19, 2024). Its prompts are templates filled at runtime with variables such as the task and its context. This Python method does the filling:

```python
def _format_prompt(self, template: str, **kwargs) -> str:
    try:
        return template.format(**kwargs)
    except KeyError as e:
        raise ValueError(f"Missing required prompt variable: {e}") from e
```

A placeholder with no matching value raises a `KeyError`, which is re-raised as a `ValueError`. The class's `process(task, context=None)` method unpacks the `context` dictionary into both templates, so Lucia fixes the error by passing `context={"season": "autumn"}`.